One profile can give every user in a fleet a different permitted folder in Claude Desktop on third-party (3P), without a separate path for each account. Starting a path with `~` does this, because the app replaces it with that user's home directory, as in `~/Documents/Claude`. Environment-variable tokens such as `%OneDrive%` and `%USERNAME%` also work, but only tokens from a fixed set. A `%VAR%` outside that set, or a variable with no value on the device, causes the entry to contribute no folder. These rules apply to entries in `allowedWorkspaceFolders`.